Different causes can look identical at the level of status and type in the Compliance API. An organization that has not enabled the API and a key that is not restricted to its organization both produce a 400 of type `invalid_request_error`, yet they need different fixes. For the few responses that overlap like this, look first for an error code and fall back to the message text if the response has none. The code, when present, is located at `error.details.error_code`.